The Excel Output Spec of the tabular-review skill in anthropics/claude-for-legal requires Claude to neutralize formula injection before writing any cell in Excel, Sheets or CSV output. It treats counterparty-sourced text, such as contract quotes, party names, registered agent data and CLM exports, as attacker-controlled. A cell that starts with a character like `=`, `+`, `-`, `@`, a tab or a newline will be interpreted as a formula or break the row structure.